**Q: Claude's replies in our API app are two sentences long, but generation drags on. How can so little text take so long?**

Check how much thinking comes with those two sentences. In the approximate wall-clock time of a Claude API task, the generation term is output tokens ÷ output speed. Thinking counts among the output tokens whether or not it is displayed, so a brief visible reply can sit on top of a much larger token count.

The term shrinks in two ways: produce fewer output tokens, thinking included, or get faster output, meaning more tokens per second. Neither change is free, so confirm answer quality with an eval and time the result.